Airtree is a venture capital firm that backs founders in Australia and New Zealand. It has $2 billion in funds under management, and its portfolio of 130+ companies includes Canva, Airwallex, and Linktree. Anthropic interviewed Jackie Vullinghs, a Partner at Airtree, for a customer Q&A about Claude Cowork, the product that lets Claude work with local files and complete tasks autonomously. In the conversation, Vullinghs explained how the fund rolled Cowork out across its teams and built it into shared firm infrastructure.